`session.status_idle` is the event that a Claude Managed Agents (beta) session emits when the agent has nothing more to do. It replaces the stopping decision that you make yourself in a Messages API agent loop, for example by breaking when `response.stop_reason == "end_turn"`. A Python client reading the session's event stream, here `stream`, can stop like this:

```python
for event in stream:
    if event.type == "session.status_idle":
        break
```